**Two meanings of the `status` `failed`**

`failed` is a Security posture `status` in the Claude Compliance API that applies to automatic and manual controls alike. It can mean that the current value does not meet the recommended value. It can also mean that an attestation omitted from the response produced the result, in which case `attestation` is `null` and gives no hint of the cause. The response has no field for the kind of control, so `current_value` serves instead: on a `failed` control, `null` there marks a manual control.

```python
is_manual_failure = control["status"] == "failed" and control["current_value"] is None
```